# A conversation about a `kubectl apply` MCP tunnel with a mistyped domain

**Tomasz:** Our Claude Enterprise MCP tunnel points at the wrong domain. I've edited `tunnel.domain` but haven't deployed. Do I delete the stored domain and run the setup component again?

**Ines:** How was it installed?

**Tomasz:** With `kubectl apply`.

**Ines:** In that case, no. An install made that way always uses your own server certificate, and setup doesn't run with that option. Removing the stored domain and rerunning setup belongs to the other path, where setup issues the server certificate. Those installs do it for any correction, even one that touches only the tunnel ID.

**Tomasz:** Could I do both sets of steps to be safe?

**Ines:** Follow only the steps for the certificate type you have. Yours has four, and they go in sequence. First, check the certificate against the correct domain. Second, if a check fails, renew the certificate for that domain.

**Tomasz:** And third?

**Ines:** Third is correcting added hosts, which applies to Docker Compose, so you pass over it. Fourth, apply the change in the cluster. On Compose that last step would happen on the affected hosts instead.

**Tomasz:** So the certificate has to be right before anything is deployed.

**Ines:** Yes, the check and any renewal come ahead of applying the change. Afterward, test the tunnel with a tool call. That test follows both paths, whoever issued the certificate.

**Tomasz:** Does our release matter?

**Ines:** Only for a research preview tunnel, one whose page in claude.ai shows a **Beta** badge or **Beta token**, or lacks a **Connect tokens** section. Those need release 3.0.0 or later for this procedure.